**`claude ultrareview` prints "Error: Workspace not trusted. This terminal ..." What's wrong with my terminal?**

Either it reported no row and column count, or it's too small to fit the trust question along with its warnings. Claude Code needs to show those before reviewing a folder you haven't trusted, so `claude ultrareview` exits with code 1 and no review starts.

You have two ways forward. The first is to enlarge the terminal, or switch to one that reports its size, and run `claude ultrareview` again. The second works anywhere outside your home directory: run `claude` in that folder once and accept the workspace trust dialog, after which later runs there don't ask. Trust for the home directory is never saved, so the second option doesn't apply to it.